Retention in Anthropic's Compliance API keeps activities for 6 years, but the record has a starting point. Recording begins when the Compliance API is first enabled for the organization, it is not retroactive, and earlier activity is never backfilled into the Activity Feed. One category is treated differently: for an organization enrolled in Access Transparency, Access Transparency events are recorded even while the Compliance API is off.